# Pre-mortem: fifty PDF fields, one spreadsheet, no checkpoint

A pre-mortem lists the ways a design could fail before it ships. The design here is an Agent Skill (a package of instructions and scripts for Claude) that reads a spreadsheet and updates 50 form fields in a PDF in a single pass.

**What could go wrong.** On complex, open-ended work Claude can make mistakes. With nothing checking its edits, it might:

- refer to a field that the PDF does not contain
- produce values that conflict with each other
- leave a required field unfilled
- apply an update incorrectly

**The change to make.** Put a file between deciding and doing. Claude records its intended edits in `changes.json`, a script validates that file, and the changes are applied only afterward. This is the plan-validate-execute pattern: a structured plan first, a scripted check second, execution third. The whole sequence reads analyze → create plan file → validate plan → execute → verify.

**How the risks shrink.** Problems surface during validation, before the PDF has been altered. The verdict comes from a script, which makes it objective and machine-verifiable. Claude can rewrite `changes.json` as many times as needed while the original document stays untouched. When something fails, the error message identifies the particular problem.

**What the validator should say.** That last benefit depends on the wording, so write validation scripts that are verbose and specific. For the first risk on the list, a useful message is:

```text
Field 'signature_date' not found. Available fields: customer_name, order_total, signature_date_signed
```

The message names the faulty entry and lists the real field names, which helps Claude correct the plan.